Kwame maintains a nightly job that matches approval events to a table of his company's organizations. He wrote it around identifiers such as "org_01HX...", and a colleague reviewing the code asked whether that is still the right key.

The job reads `parent_organization_centralized_management_organization_updated` activities from the Claude Compliance API (`GET /v1/compliance/activities`). These record changes to an organization's approval of its parent's Centralized Management setup. The field Kwame uses, `target_organization_id`, is deprecated. Its replacement is `target_organization_uuid`, the UUID of the organization whose approval changed.

One exception affects older history: `target_organization_uuid` is not set on events recorded before the field existed. Kwame's Python code can prefer the UUID and fall back only when it is missing:

```python
org = activity.get("target_organization_uuid") or activity["target_organization_id"]
```

The two fields hold different kinds of identifier, so his table needs to resolve both.